People who handle a civil case on their own, with no attorney appearing for them, are called self-represented litigants. Among the plugins in the Claude marketplace on claude.com, one offers civil legal guidance aimed at this group and can be added to Claude from its listing page. That plugin is named Courtroom5.